A newly hired operations manager at a manufacturing company's in-house legal department keeps hearing colleagues mention a system that the lawyers and their outside law firms both use, and she wants to know what kind of product it is before her first planning meeting. The name she keeps hearing is Brightflag. In its listing in the Claude plugin marketplace, Brightflag describes itself as "the intuitive, AI-powered Enterprise Legal Management platform that empowers corporate legal teams and outside counsel to unlock business growth." That is the company's own description. It tells her the product category, Enterprise Legal Management, and the two groups it names as its users: corporate legal teams, like hers, and outside counsel, meaning the external lawyers a company engages. The same listing offers a plugin that connects Brightflag to Claude.